The `model` parameter (`Model` in the C# and Go SDKs) carries a deployment name when you call Claude in Microsoft Foundry. Unless you chose a custom name in the Foundry portal, that name is the model ID, such as `claude-opus-5-6`. Checking it is part of resolving `Model not found`, `Deployment not found` and `Invalid model parameter`. This Python example uses a default name:

```python
from anthropic import AnthropicFoundry
from azure.identity import DefaultAzureCredential, get_bearer_token_provider

token_provider = get_bearer_token_provider(
    DefaultAzureCredential(), "https://ai.azure.com/.default"
)
client = AnthropicFoundry(
    resource="example-resource",  # your resource name
    azure_ad_token_provider=token_provider,
)
message = client.messages.create(
    model="claude-opus-5-6",  # deployment name
    max_tokens=1024,
    messages=[{"role": "user", "content": "Hello!"}],
)
print(message.content)
```